**Q: We've piled up a bunch of old setting templates in Zoom Phone. I figured I'd just call DELETE on each one through the setting templates API. That's there, isn't it?**

The Zoom Phone API inventory in the partner-built Zoom plugin for Claude lists no delete operation under the Setting Templates tag. That tag has four operations:

```
GET   /phone/setting_templates                listSettingTemplates
POST  /phone/setting_templates                addSettingTemplate
GET   /phone/setting_templates/{templateId}   getSettingTemplate
PATCH /phone/setting_templates/{templateId}   updateSettingTemplate
```

With these you can list templates, add one, get a template's details by `templateId`, and update it. You may be thinking of the separate Provision Templates tag, which does include `DELETE /phone/provision_templates/{templateId}` (`deleteProvisionTemplate`). The plugin says its inventory mirrors the official Zoom API Hub OpenAPI document for Phone.